**Claude Code: will a dynamic workflow eat more of my plan than just chatting?**

*I assumed background workflows in Claude Code were separate from my usage, since they don't run in my conversation. Is that right?*

No. A dynamic workflow is a JavaScript script, written by Claude, that orchestrates many subagents in the background, and its runs count toward your plan's usage and rate limits. Running outside your conversation doesn't make it free.

Expect it to be heavier, too. Because a workflow spawns many agents, one run can consume meaningfully more tokens than if you and Claude had worked through the identical task in conversation. Budget for a workflow as a multi-agent job drawn from the same plan allowance.